The Business API Inbox for WhatsApp plugin, which manages a TimelinesAI inbox from Claude, has a prerequisite: the user needs a WhatsApp Business API number connected to TimelinesAI. A user who has no such number yet can set one up in TimelinesAI. The plugin is made by IniTech Software (TimelinesAI) and appears in the Claude marketplace.